**`/mnt/memory`: the one directory an operator creates**

`/mnt/memory` must exist before a self-hosted Claude Managed Agents worker that serves memory stores is started. This command creates it and gives ownership to the current user:

```bash
sudo mkdir -p /mnt/memory && sudo chown "$USER" /mnt/memory
```

Nothing below that level should be made by hand. The SDK's `EnvironmentWorker` creates each store's directory at session start and deletes it at session end. If it finds something at the store's path already, it refuses the work item.